**Q: I have eval results for eight Claude model and effort setups. How do I tell which ones are a waste of money?**

Plot them the way the Claude Cookbook notebook "Cost Optimization on the Claude API" (published August 9, 2026) does. Each configuration becomes a point, with cost per 10k tasks on one axis and mean pass count across its trials on the other.

The Pareto frontier is the best pass rate available at or below a given cost, and the notebook draws it as a staircase. Points in the shaded "dominated" region are the wasteful ones: each costs more than some frontier point without scoring higher. To find the frontier, sort configurations cheapest first and keep only those that raise the best mean pass count seen so far.